**We never ran a domain claim, so withheld instructions can't affect our members, right?**

They still can. A domain claim asks people to move their personal account's data into an organization or start fresh without it. The Compliance API's user preferences endpoint (beta, Claude Enterprise organizations only) withholds both `conversation_preferences` and `cowork_global_instructions` for any member who:

- picked the start-fresh option in a domain claim,
- let a domain claim's response deadline pass, or
- began moving personal account data into an organization before September 1, 2026 (UTC).

That third case needs no domain claim, and it counts even when the move never finished. The claim or move may also involve any organization, including one outside your parent organization.